**Do workflow agents eat into the same 128 turns that our ordinary sessions use on self-hosted Claude Managed Agents? I assumed it was one shared pool.**

They don't share it. When `scheduler.max_concurrent_turns` is at its default, each self-hosted Claude Managed Agents server runs up to 128 workflow agents at once, and those come on top of its 128 other turns. Workflow agents are the agents started by a dynamic workflow, a beta feature in which an agent writes a script that launches many agents and combines their results. A busy server can therefore be handling 128 workflow agents and 128 other turns at the same moment. Keep that figure apart from the size of a run: by default, one run can start 1,000 agents.